Reading a self-hosted sandbox trace for Managed Agents from the bottom up shows three levels. The Claude API span for a request that sends a tool result is nested under that same request's Anthropic SDK span. That SDK span, along with the spans for the worker's other requests and for each tool that it ran, is grouped by work item. The environment worker in the Python, TypeScript, and Go SDKs creates the grouping span, one per work item, and names it `anthropic.environment.work`.